Three Claude API cost changes are tried in turn: prompt caching is kept, a lower effort setting is reverted, and a model change comes next. The model change gets compared with the caching-only setup, not with the application as it first stood and not with the reverted effort setting. This reference is the previous kept configuration, and it moves forward only when a change is kept. Because each of the three was a separate diff, undoing the effort change left caching untouched.